Code that reads back information on an OpenTelemetry API tracing destination in Claude Platform can look in the response for a field about state and a field about delivery health. Their exact names are `state` and `delivery_health`. They come in responses from the telemetry destinations API, and their definitions are in its reference under the beta path `https://platform.claude.com/docs/en/api/beta/organization/telemetry_destinations.md`.